**Q: No public ports, period. That's how my homelab is set up. Can Claude still call an MCP server running there?**

Yes, through an MCP tunnel, the Claude Platform feature for connecting Claude to a private MCP server. Anthropic's MCP tunnels quickstart demonstrates the case you describe: once its containers are running, Claude reaches the sample server at `https://echo.<your-tunnel-domain>/mcp`, and nothing is listening on a public port. The machine does need outbound internet access.

You have to ask for the feature first. MCP tunnels on Claude Platform are in research preview, and access is requested at https://claude.com/form/mcp-tunnels. If you use Claude Enterprise, look for the separate guide on MCP tunnels in Claude Enterprise.